Community structure, moderation, recognition and users are the four subjects that appear in the names of one set of admin tools for Claude. Three of the names end in `_overview`: `admin_moderation_overview`, `admin_recognition_overview` and `admin_user_overview`. The remaining one is `admin_community_structure`. Together they make up the admin group of the Gainsight (Customer Communities) plugin in the Claude marketplace.